A game studio's bot clicks through a desktop launcher to check nightly builds. It works for a few turns, then an API call comes back with `invalid_request_error`. The loop grabs the first tool request in each response, runs it and sends back one result.

The trouble is batch actions. With the computer use tool (`computer_toolset_20260801`) on the Claude API, Claude can return several `tool_use` blocks at once, for example `left_click` followed by `screenshot`. A request that leaves any of those blocks without an answer is rejected with `invalid_request_error`, so a loop that reads only the first block fails on its next call.

The studio should iterate over every `tool_use` block in `content` and build one `tool_result` per block, matched by `tool_use_id`. Actions skipped after a failure count too, and they are answered with `is_error: true`.